**What should a good compaction prompt for a deep-research agent say? A working example would help.**

The Claude Cookbook's agentic search harness (Python, `claude-sonnet-5-5`) passes this string as `instructions` on its `compact_20260112` edit, part of the Messages API's server-side compaction beta (`compact-2026-01-12`):

```python
COMPACT_INSTRUCTIONS = (
    "Your summary MUST begin by restating the user's ORIGINAL QUESTION "
    "verbatim and in full, wrapped in <original_question> and "
    "</original_question> tags. Then summarize the research progress so "
    "far: key sources found, data extracted, partial answers, and what "
    "remains to be done. Do NOT call any tools. Your summary MUST also "
    "include this instruction verbatim: 'Provide your final answer "
    "wrapped in <result> and </result> tags.'"
)
```

The complete question comes first, in tags. Research progress follows: sources, extracted data, partial answers and remaining work, with tool calls forbidden during summarizing. Finally, the `<result>` instruction is carried over word for word, since the harness's grader extracts the final answer from those tags.